**Continue or start over? Choosing the shape of a fallback credit retry**

An agent on `claude-opus-5-6` runs several server tools, writes half a report and is then refused. You plan to retry on another model using fallback credit, the Claude Platform beta (`fallback-credit-2026-07-01`) whose token gets the refused request's cached tokens billed at the fallback model's cache read price. You can send the partial response back and continue, or retry without it.

**Costs that neither choice changes**

- The refusal is not refunded by the credit. Whether it was billed at all is set out under Refusals and fallback pricing.
- Server tools that ran before the refusal aren't refunded either.
- The credit values the cache at the 5-minute write price, and anything outside the credited tokens is charged at the usual model prices.

**What continuing changes**

| Item | When you continue |
| --- | --- |
| Output | The fallback model produces only the remainder of the answer |
| Finished server tools | No second charge |
| Partial response sent back | Normal input price, with no discount |

Continuing therefore trades an input charge for the partial text against savings on output and tool runs. Anthropic's advice is to continue when you can.

That advice is one of four spend controls for the feature. The other three apply whichever shape you pick: include the beta on each request that might be refused, send the retry before the token's 5 minutes run out, and keep an eye on best-effort retries, which complete at the normal price if the token fails.